**Pre-Release Checklist: A Java Service That Uploads Expiring Files to Claude**

Run through these checks before shipping a Java service that uses the Claude Files API, the part of the Claude API that accepts file uploads which messages can then reference by ID.

1. **Confirm the SDK version.** Calling `client.files()` without a beta header depends on Java SDK 2.56.0 or later. Upgrade the dependency if the build resolves anything older.

2. **Search the codebase for `files-api-2025-04-14`.** That string is the Files API beta header. The API has left beta, so the header is no longer needed. Older code that sends it can move to plain `client.files()` once check 1 passes.

3. **Look at how the service reads expiry.** A request carrying `files-api-2025-04-14` receives the expiry field only for files that have an expiry set. The recommended route for expiry work in Java is `client.files()` with no beta header, so make sure the expiry logic runs on that path.

4. **Validate every value passed to `expiresInSeconds`.** This setting on `FileUploadParams.builder()` gives a file its lifetime. It accepts whole seconds only, no fewer than 3,600 (1 hour) and no more than 7,776,000 (90 days). A configured value of 600 is below the floor, and 10,000,000 is above the ceiling. Check units too: a setting written as `60` and meant as minutes has to become `3600L`.

5. **Review what the service assumes about deletion.** Setting an expiry does not guarantee that a file is deleted. If any data-handling logic leans on expiry, have its owner read File expiration at `https://platform.claude.com/docs/en/build-with-claude/files.md` before the release goes out.